**Does the choice of cloud or model limit schema support?**

Picking a platform doesn't cost a team the ability to get schema-following responses from Claude. Microsoft Foundry, Claude Platform on AWS, Amazon Bedrock and Amazon Bedrock (bedrock-runtime), both the Google managed and Anthropic managed versions of Claude Models on Google Cloud, and the Claude API all provide it, for all models. What matters is the interface: requests go through the Messages API at `/v1/messages`, while Managed Agents doesn't have the capability. The feature is called structured outputs.